A developer maintains a cost dashboard for a manual-lookup chatbot that rereads the same long equipment manuals on every question. The dashboard hardcodes one multiplier, a tenth of the input price, for tokens read from the prompt cache. After a switch to Claude Fable 5.1, its estimates run too high.

Cache read pricing differs by model, so a single constant is wrong. On Claude Fable 5.1 and Claude Mythos 5.1, a prompt cache read costs $0.25 USD per million tokens. That is 0.025x the base input price of $10 per million tokens. When the two models launched on September 1, 2026, other models charged 0.1x.

The dashboard should store the read rate per model and use 0.025x for `claude-fable-5-1` and `claude-mythos-5-1`. Only the read price needs this correction, because cache write pricing is unchanged on these two models.